Marcus has just taken over a portfolio of renewals and wants ready-made help judging which customers are at risk. His company's admin controls add-ons, and he isn't sure what has been approved.

The Sales plugin for Claude Cowork is the starting point he is after. It provides skills for account research, call prep, pipeline review and account health. It ships with /pipeline-review and other customer success skills that are already structured to weigh usage, tickets and sentiment into one call.

Marcus doesn't have to wait for approval, though. For account tracking the plugin is optional. If his admin manages plugins and Sales isn't available yet, he can skip it and write a plain prompt in Cowork asking for a red, yellow or green health summary with two actions. That prompt works without the plugin.